**Checking the default model without being an Owner**

Employees at a law firm keep asking the support technician, Noor, which model Claude starts with and which team they've been placed in. She has an admin permission for billing, but the pages with those answers are missing from her organization settings.

In Claude Enterprise organization settings, three pages depend on the Identity & Access admin permission: Groups, Roles, and Models, which holds the default model and model access. Either View or Manage opens them.

Noor only needs to read these pages, so "Can view" is the right level. It shows the settings with every control disabled or read-only, whereas "Can manage" would let her edit roles and expand her own access. An Owner sets the level on the Permissions tab of a custom role assigned to her group, and her role must be "Custom."